`claude plugin tag` is a command added in Claude Code 2.1.118. It creates release git tags for plugins, with version validation. The release also made one kind of skipped update visible: when auto-update skips a plugin because of another plugin's version constraint, the skip appears in `/doctor` and in the `/plugin` Errors tab.

```bash
claude plugin tag
```